A solutions architect named Tomasz has been asked to sketch how Claude will reach the company's other software. A colleague's draft diagram shows a single box labelled "integration", as if every link between Claude and an outside tool were built the same way.

That box needs to be split in two. A connector is an integration between Claude and an external tool or data source, and Claude supports two connector architectures. The first is the web-based connector, which uses Remote MCP (Model Context Protocol). The second is the desktop connector. For his Claude Enterprise rollout, Tomasz should list the tools he wants to link and mark each one as web-based or desktop. Anthropic's ready-made web connectors belong to the first group, since they use Remote MCP.